Okta already hands signed tokens to a construction firm's site-diary summarizer. What the firm's developer cannot find is the place to tell Anthropic that those tokens should be accepted.

That step belongs to Workload Identity Federation (WIF), which trades an Okta JWT for a short-lived Claude API access token, and it is done in the Claude Console:

1. Open the Workload identity page at `platform.claude.com/keys/workload-identity`.
2. Click **Connect workload**.
3. Select **Custom OIDC**.

The wizard walks him through registering the issuer (his Okta custom authorization server), creating a service account, and creating a federation rule that matches the token to that account. It creates these resources for him, provided he has permission to create them in his Anthropic organization. If he prefers scripting to clicking, he can send the same values to the Admin API instead.